`fetchOptions.proxy` is the proxy setting for the Anthropic TypeScript SDK (`@anthropic-ai/sdk`) when it runs on Bun. Its value is the proxy URL as a string. `fetchOptions` is the object through which the SDK accepts custom `fetch` options, and proxy options inside it are runtime-specific: Node.js and Deno use different ones.

```typescript
const client = new Anthropic({
  fetchOptions: {
    proxy: "http://localhost:8888"
  }
});
```